**Filtering a C# Bedrock response down to its text blocks**

To turn a Claude reply from Amazon Bedrock into a string in C#, take each content block's `Value`, keep the `TextBlock` items and join their `Text`:

```csharp
Console.WriteLine(
    string.Join("", response.Content
        .Select(block => block.Value)
        .OfType<TextBlock>()
        .Select(textBlock => textBlock.Text)));
```

Here `response` is the awaited result of `client.Messages.Create`. To fail with a clear message when no AWS credentials are configured, guard the lookup while building `client`, an `AnthropicBedrockClient` from the namespace `Anthropic.Bedrock`:

```csharp
AnthropicBedrockClient client = new(
    await AnthropicBedrockCredentialsHelper.FromEnv()
    ?? throw new InvalidOperationException("AWS credentials not configured.")
);
```